**Q: More context always makes Claude's support answers better, right? I plan to keep adding to the prompt as our knowledge base grows.**

That plan has limits. Once a Claude customer support chatbot deals with large amounts of static context (material that stays the same) and dynamic context (material that changes), including everything in the prompt can cause three problems: high costs, slower response times, and reaching context window limits.

Retrieval Augmented Generation (RAG) is the technique to consider in that scenario, because it can improve both performance and efficiency. With RAG, the application retrieves the information relevant to the customer's current query and passes that to Claude, so the prompt no longer has to carry all possible context every time.